Before implementing a Zoom video feature in Unity, a developer is advised to confirm every API and every event that the work will use in the wrapper's reference docs. The same guidance says to assume that feature coverage may be partial relative to the native SDKs. Both recommendations concern the Zoom Video SDK Unity wrapper, and both come from the compatibility notes in the video-sdk skill's Unity versioning reference, part of the partner-built Zoom plugin in the anthropics/knowledge-work-plugins repository.